**Q: Hand-rolled retry after a Claude Opus 5.6 refusal, no server-side fallback. Which target models does fallback credit cover?**

Three of them: Claude Opus 5.5, Claude Opus 5, and Claude Opus 4.8. These are the same models that server-side fallback, the beta feature that retries refused requests for you, can use after Claude Opus 5.6 declines a request.

Fallback credit is relevant to exactly your setup, where your own code sees `stop_reason: "refusal"` and sends the request again to another model. If your retry logic targets only Claude Opus 5 or Claude Opus 4.8 today, you can point it at `claude-opus-5-5` and the credit still applies. Fallback credit is in beta.